**Why out-of-range arguments never reach a TypeScript MCP tool handler**

Suppose a client calls the weather example's `get_forecast` tool with a latitude of 120. The handler never starts, because the TypeScript SDK for the Model Context Protocol (MCP) turns away any call that violates the limits declared for the tool's arguments. Clients can also see those limits, since they are published in the tool's schema. The place to declare them is the `inputSchema` passed when registering the tool, where latitude is limited to the range from -90 to 90:

```typescript
latitude: z
  .number()
  .min(-90)
  .max(90)
  .describe("Latitude of the location"),
```